**First-week orientation: why some things say "Anthropic" and others say "Claude"**

New developers on a Claude project often notice two sets of names in older tickets and bookmarks. The explanation is a rebrand on September 16, 2025, when Anthropic unified its developer offerings under the Claude brand. Three sites that people visit were renamed that day.

| You need to | Old name and address | New name and address |
|---|---|---|
| Use the console | Anthropic Console, console.anthropic.com | Claude Console, platform.claude.com |
| Read documentation | Anthropic Docs, docs.anthropic.com | Claude Docs, docs.claude.com |
| Find help articles | Anthropic Help Center, support.anthropic.com | Claude Help Center, support.claude.com |

The console had a transition period. Anthropic announced that the Claude Console would be served at both its old and new URL until January 12, 2026, and that console.anthropic.com would then redirect automatically to platform.claude.com. The documentation address in the table was itself superseded on November 19, 2025, when the docs moved to platform.claude.com/docs.

The parts that programs depend on were left alone. API endpoints, headers, environment variables, and SDKs all remained the same, and existing integrations kept running without any changes.

This gives a simple rule for a newcomer who is tidying a project. A link to the console, the docs, or the help center in a README or onboarding note can be updated to its Claude address. An API endpoint, a request header, an environment variable, or an SDK import should not be renamed on account of the rebrand, since the September 2025 announcement changed none of them. A search-and-replace of "anthropic" with "claude" across source code would alter interfaces that Anthropic deliberately kept.